These `mcp-proxy` log commands list recent requests through a Claude Enterprise MCP tunnel. Docker Compose, from the deployment directory:

```bash
docker compose logs --since 2m mcp-proxy | grep "request completed"
```

Helm, for an install named `mcp-tunnel`:

```bash
kubectl -n mcp-tunnel logs -l app.kubernetes.io/component=gateway \
  -c mcp-proxy --prefix --tail=-1 --since=2m | grep "request completed"
```

Pick the line whose `request_host` is the connector's hostname; `status` is your MCP server's response. `200` or `202` at the time of the request means the tunnel works, and `401` before sign-in is normal. With no line or another status, find where the request failed.